Every Monday a general counsel's deputy skims a dozen agency websites and still worries that she missed something. She has just configured the regulatory-legal plugin from Anthropic's claude-for-legal repository and wants to see whether it can replace the skim. The command for this is:

```
/regulatory-legal:reg-feed-watcher
```

It checks the regulatory feeds and returns a filtered digest of rulemaking, guidance and enforcement against her watchlist, the list of regulators she named during setup. The plugin's cold-start-interview skill suggests running this command first, because it shows immediately whether the feeds are calibrated to her materiality threshold. That threshold is the filter that decides whether a development appears right away, in the weekly digest, or not at all. One run tells her whether her setup answers produce a digest she will read.